Attribution sits beneath both kinds of exhibit in an earnings update report: tables end with a source line, and charts are followed by "Source: [Source]". Above each chart goes a caption in the form "Figure X - [Title]", and charts are styled professionally. Tables also use shaded header rows and clearly written column headers. The earnings-analysis skill in the earnings-reviewer plugin (GitHub repository anthropics/financial-services) sets these out as its All Tables Requirements and All Charts Requirements.